A help desk technician gets a ticket from an architect: she told Claude to stop asking for the rest of the task, yet it asks again whenever a floor plan from her project folder goes into her deck. The technician should check her version of Claude Desktop on third-party (3P), because the reach of **Allow for this task**, the standing approval for changes to designs and decks in a task, depends on it.

Before 20.10192.0, Claude asks about every change that uses a file from outside the task's outputs folder, even after that choice. Before 20.12914.0, Claude asks before each upload of a file from outside the outputs folder.

Updating to 20.10192.0 extends the choice for saves to folders connected to the task, for files Claude can read there without asking. Version 20.12914.0 does the same for uploads. Some files, such as those named like password or key files, still prompt.